**Q: Do I have to know exactly what I want before creating a skill in Claude? I usually figure out my process as I go.**

You don't. Claude Academy's AI Fluency for Scientists (beta) course describes two ways of making a skill, the set of written instructions that Claude opens when a job matches it.

1. **Describe it upfront.** Tell Claude what you want the skill to do before any work happens.
2. **Work first, then convert.** Do the job, and afterwards ask Claude to turn what you did into a skill.

The second route matches the way you work. The course's own exercise has learners practise the first one: they describe the skill in a sentence or two, get Claude's help scoping it, and then have Claude write the instructions.